**Pairing conversation: wiring a first message into a Claude Managed Agents session (Go SDK)**

**Priya:** I have `agent.ID` and `session.ID`. Which one do I use to ask the agent for something?

**Tomás:** The session ID. Sending events is `Send` under `client.Beta.Sessions.Events`. The agent ID belongs to lifecycle calls under `client.Beta.Agents`, meaning `Update`, `Archive` and `Versions.ListAutoPaging`.

**Priya:** I tried assigning my prompt straight to `Content`.

**Tomás:** `Content` on `anthropic.BetaManagedAgentsUserMessageEventParams` isn't a string. It is a slice whose elements are `anthropic.BetaManagedAgentsUserMessageEventParamsContentUnion`. For text you set `OfText` to a pointer to a text block, and that block's `Text` field accepts an ordinary Go string.

```go
msg := &anthropic.BetaManagedAgentsUserMessageEventParams{
    Content: []anthropic.BetaManagedAgentsUserMessageEventParamsContentUnion{{
        OfText: &anthropic.BetaManagedAgentsTextBlockParam{
            Text: "Summarize the repo README",
        },
    }},
}
```

**Priya:** Good. I'll send it and afterwards start listening.

**Tomás:** Swap those steps. The listening side is a server-sent events (SSE) stream, and it begins at the moment you open it. Whatever the session did before that moment is not delivered on it.

**Priya:** So listening late means missing the events in between.

**Tomás:** Yes. The pattern is called stream-first: open the stream, then send.

```go
stream := client.Beta.Sessions.Events.StreamEvents(ctx, session.ID, anthropic.BetaSessionEventStreamParams{})
defer stream.Close()

if _, err := client.Beta.Sessions.Events.Send(ctx, session.ID, anthropic.BetaSessionEventSendParams{
    Events: []anthropic.BetaManagedAgentsEventParamsUnion{{OfUserMessage: msg}},
}); err != nil {
    panic(err)
}
```

**Priya:** And the reading comes third?

**Tomás:** Right. Loop on `stream.Next()` and take each event from `stream.Current()`.